Two pages are what a scientist is meant to receive after working with Claude on how their project should be evaluated: the first on Framework and Scoring, the second on Communication and Alignment. The instruction to write them comes from the Optimization Function Selection skill in the bio-research plugin, kept in Anthropic's knowledge-work-plugins repository, which calls this deliverable the Impact Assessment Document.